Closing a ticket properly matters to Devon, a systems administrator at a logistics firm. The ticket asks him to remove a retired Claude Console organization, and he wants a clear sign that the job went through before he marks it as done.

Claude Console gives that sign on screen. When a Console Admin finishes deleting an organization, an "Organization deleted" confirmation appears in the upper right corner. It comes after the full sequence: clicking the red "Delete organization" button at platform.claude.com/settings/organization, clicking "Acknowledge & continue", typing "delete [your org name]", and clicking "Delete this organization."

Devon may see something else instead. A prompt to pay an outstanding balance means the balance must be settled before deletion can move forward. A message about contacting the Support team means the organization cannot be deleted through the self-service pathway. In either case the ticket stays open.